**Incident write-up: failures missing from a Go worker's Claude API metrics**

A queue worker written in Go sends each job to the Claude API. During a network outage, jobs failed, yet the worker's failure counter barely moved.

The handler had been built the usual way for the Go SDK. It unwrapped `err` into `*anthropic.Error` with `errors.As` and switched on `StatusCode`, with a 404 case for a bad model ID or resource, a 429 case for backing off, and a default for other API errors. All counting happened inside that block, and nothing followed it.

The gap came from what a failed match means. If `errors.As(err, &apierr)` returns false, `err` is not an API error response. It is a transport-level failure, such as a `*url.Error` wrapping a `*net.OpError`. Such errors never reach the switch, and its `default` case does not see them either.

The repaired handler adds an `else` branch:

```go
_, err := client.Messages.New(ctx, params)
if err != nil {
    var apierr *anthropic.Error
    if errors.As(err, &apierr) {
        log.Printf("api error type=%v", apierr.Type())
        switch apierr.StatusCode {
        case 404:
            // fix the model ID or resource
        case 429:
            // back off and retry
        default:
            // other API error
        }
    } else {
        log.Printf("transport failure: %v", err)
    }
}
```

The team also began logging the API error type string, a name such as `"rate_limit_error"`. In Go it comes from the method `.Type()`. An engineer used to other SDKs had first reached for their spellings, which are `.errorType()` in Java and `.type` in Python, TypeScript, Ruby and PHP.

Network failures count as retryable, so the `else` branch now requeues the job. A 429 is retried as well, unless a monthly spend cap caused it.